`ant apply agents environments` creates the agent and environment for the claude-quickstarts Slack × Claude Managed Agents bridge and writes their IDs to `claude-lock.json`, which the bridge reads at startup. Authenticate first with `ant auth login` or by exporting `ANTHROPIC_API_KEY`. The IDs need not go in `.env`; that file holds the Slack secrets.

```bash
ngrok http 3000
ant auth login
ant apply agents environments
cp .env.example .env
```

Optionally set ngrok's public URL as `BASE_URL` in `.env`, and the startup log prints both full webhook URLs.